A warehouse-labeling company is porting its cost reporter from Java to C#, and the developer's search-and-replace list needs the right names for the spend and running-time values of each agent run.

Claude Managed Agents (beta) spells these usage fields differently per SDK language. The JSON names are `list_cost`, the consumption priced at public list rates, and `active_seconds`, the active time. Java and PHP write them `listCost` and `activeSeconds`. C# and Go capitalize them as `ListCost` and `ActiveSeconds`, and in those two languages the `usage` object is `Usage` and the session's `budget` is `Budget`.

The port therefore changes `listCost` to `ListCost`, `activeSeconds` to `ActiveSeconds`, `usage` to `Usage` and `budget` to `Budget`. The same names apply on the session and on each session thread's own usage, with the session's `ListCost` being the authoritative cost.